# Reference card: how Claude Managed Agents reacts to your webhook endpoint

Each time Claude Managed Agents (beta on the Claude API and Claude Platform on AWS) delivers a webhook event, the outcome decides what happens next. A handler's job is to parse the body, branch on `data.type`, fetch the resource by its ID, and answer. In the Python SDK, a `session.status_idled` event leads to `client.beta.sessions.retrieve(event.data.id)`.

| Outcome of the attempt | Result | `disabled_reason` |
| --- | --- | --- |
| Any `2xx`, such as 200 or 204 | Acknowledged; the sustained-failure window resets | None |
| Any `3xx` | Redirect not followed; disabled immediately, on the first attempt | `auto-disabled: endpoint URL returned a redirect (3xx)` |
| URL resolves to a non-public IP address at connection time | Disabled immediately | `auto-disabled: endpoint URL resolved to an invalid address` |
| Any other failure | Counts against the endpoint and is retried | None yet |
| Failures with no interruption for a sustained period | Disabled | `auto-disabled after sustained delivery failures` |

**Retry budget.** Three attempts is the maximum per endpoint and event, spaced by jittered exponential backoff of 5 to 120 seconds. A response that triggers auto-disable is never retried. When the last attempt fails, the event is discarded silently and isn't held for later. Since webhooks don't form a durable log, an application that needs every transition has to reconcile by listing or fetching resources through the API.

**Reading the last row.** The trigger is elapsed time in unbroken failure, not a tally of failed deliveries. One troublesome event that fails now and then can't disable the endpoint, because a single `2xx` restarts the window.

**If the URL changes.** Don't redirect. Create a new endpoint with the new URL and identical event types, delete the old one, and put the new endpoint's own signing secret in `ANTHROPIC_WEBHOOK_SIGNING_KEY`.